**Get Environment (Claude API, beta)**

Get Environment is a beta endpoint of the Claude API that fetches one environment when given its ID. The request uses the HTTP GET method, and the ID goes into the path:

```
GET /v1/environments/{environment_id}
```

The caller substitutes a real identifier, such as `env_011CZkZ9X2dpNyB7HsEFoRfW`, for `{environment_id}`. The answer describes that one environment as a `BetaEnvironment` object, the Claude API's resource for both cloud and self-hosted environments. Get Environment appears among the beta endpoints in the Claude API reference.